Yesterday Ingrid, a front-end lead, had Claude working on a repository from her company's self-hosted GitHub in a private chat. Today she asked for the same repository in the team channel, and Claude couldn't reach it, although she has push access and her account is connected on claude.ai.

Claude Tag treats the two places differently. A person's own GitHub Enterprise connection is used in one-to-one direct messages and doesn't apply in channels. In a channel, Claude works with the GitHub Enterprise Server repositories granted through bundles, exactly as it does for github.com; a bundle's grant makes a repository available wherever that bundle applies. The fix is to grant the repository in a bundle that applies to Ingrid's channel, selecting the registered host in the **GitHub instance** picker of the dialog for adding a repository.